**Base URL is exported. Which `ant` commands still need a profile flag for self-hosted Claude Managed Agents?**

All of them except the worker commands, if you want them to use the profile from your login. In a terminal where `ANTHROPIC_BASE_URL` holds your server's URL, the split looks like this:

- `ant beta:worker` commands reach your server through the variable. They ignore `--profile`, so adding it changes nothing.
- Other `ant` commands take `--profile cma-server` to use the profile that `cma-server-admin login` wrote.

```bash
export ANTHROPIC_BASE_URL=https://cma.example.com
```

The flag doesn't replace the variable: without the export, `ant` can send a request to `api.anthropic.com` even with the profile passed. If you also use Claude Code, keep a different profile as the default, or Claude Code can send your token to the Claude API.